**Re-exported my admin token and still get 401. Next step?**

*Interactive session, `ant` CLI, managing federation rules via the Claude Admin API.*

Sign in again, then export again. Interactive `org:admin` tokens are short-lived, and recovery has two stages. You've done the first, which is rerunning the export that refreshes `ANTHROPIC_AUTH_TOKEN`. When 401 responses continue, repeat the `ant auth login` command that you used originally and follow it with the export:

```bash
ant auth login --profile admin --admin
export ANTHROPIC_AUTH_TOKEN=$(ant auth print-credentials \
  --profile admin --access-token)
```

If your original sign-in used `--scope "org:admin"` in place of `--admin`, use that form again. Run both commands in the shell that makes the requests.